Halfway through enabling context editing for a used-car inspection assistant, a developer has changed her call to `client.beta.messages.create()` and wonders whether anything remains to be done.

One step does. Going through `client.beta` gives access to beta API features, but the Anthropic Python SDK enables a particular one when its beta header, the string that identifies the feature, appears in the `betas` field of the message request. Context editing is a beta feature whose header is `context-management-2025-06-27`. She adds it as an item in a list:

```python
from anthropic import Anthropic

client = Anthropic()

response = client.beta.messages.create(
    model="claude-opus-5-6",
    max_tokens=1024,
    messages=[{"role": "user", "content": "List the brake checks."}],
    betas=["context-management-2025-06-27"],
)
```

To enable some other beta feature, she would put that feature's own header in `betas`.